**Q: I've always wrapped Claude API calls in one catch-all for the base exception. Simpler code, so what's the downside?**

A single broad catch-all discards the per-status information that the SDK's distinct exception classes exist to give you. Order your `catch`, `except` or `rescue` clauses from the most specific subclass to the base class, and write a separate clause for each category you handle differently. The main split is retryable failures (429, 500 and above, network errors) versus non-retryable ones (the other 4xx statuses). One exception applies within 429: a response caused by a monthly spend cap is not retryable.

This chain shape applies in every Claude API SDK except Go and Rust. Go, for example, returns a single `*anthropic.Error` for all non-2xx responses.